Two co-founders of a knitting pattern app disagree over lunch. One has heard that part of Claude's chat interface for developers is in beta and worries that their core feature rests on something unfinished. The other has seen the letters ZDR and is unsure whether they apply to ordinary calls.

The Claude Messages API itself has stable status. Message threads, which let the API keep a conversation between requests, are in beta, but the pattern helper's regular requests, such as this Python call, don't use them:

```python
import anthropic

message = anthropic.Anthropic().messages.create(
    model="claude-opus-5-6",
    max_tokens=1024,
    messages=[{"role": "user", "content": "Explain a cable stitch."}],
)
```

ZDR stands for zero data retention. Standard Messages API calls for generating Claude responses are eligible for it. The eligibility has an exception: restrictions apply to Covered Models, so whether the chosen model is a Covered Model affects the answer.